Schema lookups, action validation, rule editing and project scaffolding are four tasks that come up when building or modifying an application in SAP Mobile Development Kit (MDK). One Claude marketplace plugin lists all four as areas where it brings AI assistance to MDK work. That plugin, a Model Context Protocol (MCP) server, is SAP MDK Server.